The `aws` subpackage of the Anthropic Go SDK contains the client for Claude Platform on AWS. It comes with the SDK itself, fetched by `go get github.com/anthropics/anthropic-sdk-go/v2`. Code imports the subpackage under the alias `anthropicaws` and passes a context and a `ClientConfig` value to `NewClient`.

```go
import anthropicaws "github.com/anthropics/anthropic-sdk-go/v2/aws"
```

```go
anthropicaws.NewClient(ctx, anthropicaws.ClientConfig{})
```